**So I'm building my first little app on the Claude API with Opus 5.6, and I haven't touched any fallback settings. What will my code actually get back if the safety checks stop a request? Some kind of error status?**

You'll get a 200 response that carries a stop reason. Until fallbacks are configured on the Claude API, a request blocked by the safeguards of Claude Opus 5.6, Opus 5.5, or Opus 5 isn't passed to another model. Because the status code is 200, your app needs to look at the stop reason to tell that the request was stopped.

A fallback means re-running the blocked request on another model. API customers must opt in and configure that, since automatic switching isn't active by default on the API.